**Q: We use the advisor tool. I'm bumping the executor to Claude Fable 5.2 but planned to leave the advisor on Claude Fable 5.1. Fine?**

No, the advisor has to move too. In an advisor tool setup, the executor and the advisor are separate models, and the advisor has its own `model` setting. When the executor is Claude Fable 5.2, the advisor must be Claude Fable 5.2 or Claude Mythos 5.2. Set the advisor's `model` to `claude-fable-5-2` or `claude-mythos-5-2`.

Access determines which one you can pick. Claude Fable 5.2 is open to all customers on the Claude API, while Claude Mythos 5.2, which has the same capabilities, is limited to organizations verified through Anthropic's verification programs, such as the Cyber Verification Program.